A bakery owner named Oluwaseun posts daily specials through a Telegram bot. He would like help preparing the posts in Claude, but he is unwilling to have anything go out to customers before he has said yes to it.

The component that fits is `telegram-bot-publishing`, included in MakeBox AI's MakeBox Telegram Bot MCP plugin in the Claude marketplace. It sets up and manages a Telegram bot through MakeBox, and its description lists four things that it does. It connects the workspace, inspects the allowed destinations, prepares drafts, and publishes only after owner approval. That last condition meets Oluwaseun's requirement, since a prepared draft is not published until the owner approves it. To get started, he sets up his bot and plan at tg.makebox.ai.